**Q: Weird one: Grep in Claude Code is finding files that I'm sure were hidden by our ignore files before. Is that a bug?**

It can be the result of a deliberate change. On December 1, 2026, Claude Code 2.1.334 changed Grep, the search tool, to apply fewer ignore files in some sessions. As a result, Grep can show files that those ignore files used to hide. The change covered some sessions rather than all of them, so you may see the extra matches in one session and not in another. On 2.1.334 or later, don't count on an ignore file to keep a file out of Grep's results. To see which version you have, run `claude --version`.